**Q: With open-loop mode in the MCP Inspector's load test, what happens when all workers are busy? Does concurrency become unlimited?**

No, `--load-concurrency` still caps the calls in flight. Under `--load-open-loop`, which treats the target rate as a fixed arrival schedule, a slot that comes due while every worker is busy waits and starts as soon as a worker frees up.

Each call is timed from its scheduled start, so the wait for a worker counts toward its latency, and queueing behind a slow server shows in `latencyMs`. No slot is dropped while the run lasts, but slots still waiting when the window closes are reported in `droppedSlots`. The summary carries `"openLoop": true`. The mode requires `--load-rate` or `--load-step-by rate`.